**Q: I maintain a library that targets .NET Standard 2.0, and a friend runs a Java service built on futures. We both want to call Claude. What should each of us pull in?**

You want the NuGet package `Anthropic`, which is Anthropic's C# SDK. It supports .NET Standard 2.0+, so your target qualifies, and it integrates with `IChatClient`. The latest version is `13.25.0`. Your friend wants Anthropic's Java SDK, whose coordinates are `com.anthropic:anthropic-java` and whose latest version is `3.27.0`. Its async support is based on `CompletableFuture`, which should suit a futures-based service, and it uses the builder pattern. Both packages are general-purpose clients for the Claude Messages API.